Diagnosing a performance issue, reviewing a schema design, analyzing a query plan and planning a multi-region deployment are the CockroachDB tasks assigned to one specialized agent available in Claude Code. Its listing in the Claude plugin marketplace credits that agent with "deep knowledge of CockroachDB distributed SQL internals". It is the DBA (database administrator) agent, part of the CockroachDB plugin for Claude Code.